**Keeping inference in the same place across a model upgrade**

Where inference runs stays pinned through a model change on Claude Managed Agents (beta) only when the update repeats the pin. Consider an agent pinned to `"us"`. If its update sends no pin, the agent ends up unpinned, unless it lists other agents sharing that pin, in which case the request fails with a 400 error. Both outcomes are avoided by including the pin in the `model` object under `inference_geo`.